Subtitle translators work through whole seasons with an assistant built on `claude-opus-5-6`. When condensing a session yields nothing, the backend resends the identical request, which does nothing about the cause.

The feature is on-demand compaction on the Claude API (beta, header `compact-2026-09-04`): a request with the `compaction` parameter asks for a summary in place of a reply. Two `stop_reason` values point to size, and their fixes differ.

- `"max_tokens"`: the summary was cut off. Resend with a larger `max_tokens`. That limit covers the whole call, including thinking before the summary. Claude Opus 5.6 writes long summaries and needs at least 16,000, or at least 64,000 with streaming at `xhigh` or `max` effort.
- `"model_context_window_exceeded"`: the summarization prompt had no room. Resend with shorter `instructions` or fewer messages.

Both arrive as a 200 with empty `content`.